A user who keeps contracts in a SpotDraft workspace and wants to search, review and manage them from inside Claude can do so through a plugin in the Claude marketplace. That plugin links Claude to the workspace so that the contracts can be handled where the user already is. It is listed under the name SpotDraft.